**New to this: which Claude models let me drop a system message into the middle of a conversation, and what if mine doesn't?**

Support depends on both platform and model. On the platforms that accept mid-conversation system messages (entries in `messages` with `role: "system"`), every model with preserved thinking accepts them. Preserved thinking models include Claude Opus 5.6, Claude Sonnet 5.6 and Claude Haiku 5.5, where earlier thinking stays valid only if what came before it is unchanged.

If you're on a model that takes no system messages, you can still send a reminder. Write it as a text block in the user message. Check support again when you switch models, since the new one may not accept system messages.